Lena, a director of engineering operations, has been asked to track how many hours her developers spend reading each other's code. She fears that if this is the only number on the dashboard, people will simply read less carefully and quality will slip unnoticed.

A pairing of measurements for this situation appears in the announced topics of Anthropic's webinar "How the Claude Code team does code review," scheduled for November 18, 2026. The topic is how to measure human review time, "with revert and incident rates as the guardrail." Human review time is the quantity being measured. The revert rate, meaning how often merged changes are undone, and the incident rate act as the check alongside it. For Lena, that means reporting review time together with those two rates instead of reporting it alone.